**`cache_read_input_tokens` keeps coming back as 0 from the Claude API. No errors. Problem?**

Yes, your setup fails the quick prompt-caching health check. Don't read the lack of errors as good news, because silent invalidation is caching's dominant failure mode. A healthy setup meets three conditions:

1. Cache breakpoints are set.
2. The cached prefix contains no dynamic content.
3. `cache_read_input_tokens` is nonzero in responses.

You already know the third one fails, so look at the other two. Confirm that your requests set breakpoints, then inspect the cached prefix for anything that varies between requests. Until reads turn nonzero, any cost figures you collect for model or effort comparisons are unreliable.